The beta period for cache diagnostics on the Claude API ended on September 23, 2026. From then on, `cache-diagnosis-2026-04-07` was no longer a required header, and requests that kept sending it worked as before. A Messages request opts in by including the `diagnostics` object. The release also changed responses: every reply from `POST /v1/messages` began to include a `diagnostics` field, whose value is `null` if the request carried no `diagnostics` object.